**If I kick off a job in the Claude in Chrome side panel on my laptop, is it tied to that machine?**

It isn't. Following Anthropic's August 12, 2026 announcement, the side panel of the Claude in Chrome extension runs a Claude Cowork session, and Cowork sessions live with your account instead of on a single device. You can start the work in a browser and pick it up later somewhere else, in the Claude desktop, web, or mobile app. Continuing on a phone means using the Claude mobile app, since the Chrome extension itself did not yet run on mobile as of that date.